A file on a company drive that a member isn't allowed to open stays out of reach when that member asks Claude about it through a drive connector in Claude Enterprise. The same holds for a channel or a record that the member can't access in another connected service. Those limits persist because Claude inherits the member's own permissions from the connected service whenever it uses a connector.